"Promising", "meh", "revisit" and "sort of worked" are the verdicts in a freight-quote assistant's experiment log. The assistant runs on the Claude API, and a new engineer reading the log cannot work out which speed changes are actually in use.

The options table of a measured latency-optimization search (many changes compared on an eval) allows only four words for this. Each lever, meaning each candidate change, has a Status of kept, dropped, can't tell, or not tried, and nothing else.

The engineer maps every old entry onto exactly one of the four. A change that stayed in the result is "kept", and one that was removed is "dropped". An entry whose numbers settle nothing becomes "can't tell". An idea that never ran is "not tried", and that status also has to carry its reason.